# Decision guide: where should you start Claude Code Remote Control?

Claude Code Remote Control lets a phone, tablet, or browser continue a session that runs on your computer. It requires a Pro, Max, Ultra, Team, or Enterprise plan, because API keys are not supported, and Team and Enterprise organizations need an Owner to enable it. You can start it from the CLI, the Claude Desktop app, or the VS Code extension.

**You work in VS Code.** Type `/remote-control` or `/rc` in the prompt box of the Claude Code extension. A **Remote Control** indicator appears in the prompt box footer, and after the session connects, clicking it takes you to the session. The session URL is also posted in the conversation. Unlike the CLI command, this one takes no name and shows no QR code.

**You work in the Claude Desktop app.** In the Code tab, type `/remote-control` or `/rc` in either a local session or an SSH session. When it has connected, look for it in the session list at claude.ai/code.

In both VS Code and Desktop, a second `/remote-control` disconnects.

**You are opening a new terminal session and want to type there too.** Run `claude --remote-control` or `claude --rc`. The result is an ordinary interactive session that is also available remotely, and `claude --remote-control "My Project"` gives it a name.

**You are already in a terminal session.** Run `/remote-control` inside it.

**You want a process that waits for remote connections.** Run `claude remote-control`, which is server mode.

The last three choices are the CLI's three invocation modes. Desktop and VS Code use the slash command.